**Q: Just curious whether I broke something. My migration bot on Claude Opus 5.6 fires off tool calls immediately with no explanation. Is that known, and is fixing it expensive?**

It's a known behavior. In agentic coding, Claude Opus 5.6 can begin making tool calls before it has told the user its plan.

The fix is a system prompt instruction with two parts: describe the plan in a sentence or two before starting, then give a short update alongside the next tool call when starting a major new part of the work, changing the plan, or launching something slow.

Anthropic tested such an instruction. Claude Opus 5.6 then shared its plan first reliably, and output tokens rose by about 10 percent.